**Q: When I ask Claude something in our Slack project channel, do I have to paste in the earlier discussion first? I assumed it only sees the message I tag it in.**

That assumption doesn't hold for Claude Tag, the setup in which Claude is a member of your team's Slack workspace. Claude has read the channel before it answers, so its reply can build on what people have already posted there. You can tag it with a short question about the channel's recent work and leave out the recap. A reply that draws on something posted earlier in the channel is also the sign that Claude Tag is working properly in that channel.